A technical lead at a small agency has one afternoon to get a copied project's automation running. She needs to know which leftover settings from the original owner will actually break things.

For Anthropic's archived riv2025-long-horizon-coding-agent-demo, LEARNINGS.md supplies that triage. It presents a full audit of all five GitHub Actions workflow files for hardcoded values: `agent-builder.yml`, `stop-agent-on-close.yml`, `deploy-preview.yml`, `deploy-infrastructure.yml` and `issue-poller.yml`. For four of the files, a table lists each location, its hardcoded value and a severity.

The severity label to look for is "[must fix]". According to LEARNINGS.md, every item with that mark breaks the workflow for any new deployment, so she cannot defer those. The audit gives four such items each for `agent-builder.yml` and `stop-agent-on-close.yml`, two for `deploy-preview.yml` and one for `deploy-infrastructure.yml`. It finds no remaining hardcoded values in `issue-poller.yml`.